**Q: New to Claude Code here. Where can I see which plugins ship with it, and whether my company has forced any of them on or off?**

Run `/plugin` and open the Built-in tab, which Claude Code 2.1.333 (November 30, 2026) added. It lists the built-in plugins by group, under plain names, and it shows the ones that your organization's settings lock on or off.

The same release added a `Used by` row to `/plugin`. It concerns mods, the plugin code that extends Claude Code: a mod can provide a noun that other mods call, and the `Used by` row lists the mods that call a noun a mod provides.